**Hidden items**, an option under **View** in Windows File Explorer, helps recover a file that went missing during a task in Claude Desktop on third-party (3P) in a network folder kept offline by Offline Files. First check the same folder for a new file with an unfamiliar name, and turn on **Hidden items** if none appears. That file can hold the missing file's latest contents, and the user can copy it to the original name.